**I put `order=updated_at` on the Claude Academy enrollments call. Isn't `order` where the sort field goes?**

The field goes in `order_by`, and `order` holds the direction. For the Admin API's `GET /v1/organizations/academy/enrollments`:

| Parameter | Values | Default |
| --- | --- | --- |
| `order_by` | `created_at`, `updated_at` | `created_at` |
| `order` | `desc`, `asc` | `desc` |

To sort by last change, earliest first:

```
GET /v1/organizations/academy/enrollments?order_by=updated_at&order=asc
```

Neither parameter is required, and nor is any other parameter of this endpoint. A request with no query string sorts by `created_at`, the time the member first enrolled, in descending order. If you want the most recently changed enrollments first, `order_by=updated_at` alone does it, because `desc` is already the default.